To authenticate and opt into the right beta, a curl request needs a key made at platform.claude.com in the API keys area, sent as `x-api-key: $ANTHROPIC_API_KEY`. Alongside it go `anthropic-version: 2023-06-01`, `content-type: application/json`, and the beta header `anthropic-beta: managed-agents-2026-04-01`, which names the Claude Managed Agents beta. Every such request is addressed under `https://api.anthropic.com/v1`. With that URL stored as `BASE` and the four headers stored in an array `H`, as Anthropic's launch-your-agent reference does, creating an agent looks like this:

```bash
curl -sS --fail-with-body "$BASE/agents" "${H[@]}" -d @agent.json
```